A hotel-lobby concierge kiosk runs well for days, then every attempt to reconnect fails with a 400 that names `event_deltas`. Restarting the kiosk clears it. The cause turns out to be reconnect code that appends `agent.message` to the same list each time and never resets it.

On a Claude Managed Agents stream, `event_deltas[]` is the query parameter that opts a connection in to live previews, repeated once per event type. A 400 naming it means the opt-in is invalid. Only `agent.message` and `agent.thinking` are accepted, and a request may carry at most 100 values. The kiosk crossed that limit. An entry such as `session.status_running` would fail the same way.

A fixed list solves it, shown in Python:

```python
stream = client.beta.sessions.events.stream(
    session_id=session.id,
    event_deltas=["agent.message", "agent.thinking"],
)
```